A pharmacologist is preparing a review of how her company's candidate stacks up against related medicines that work in a similar way. She needs to know which of them were approved, how they behave alongside other medicines, and why some of their studies ended early.

The DrugBank plugin for Claude can benchmark safety across a drug class. It compares five things: mechanisms, approval status, safety profiles, drug-drug interactions, and categorized trial stop reasons, meaning the reasons trials were stopped, sorted into categories. The comparison draws on DrugBank's Biopharma OS, and an active Biopharma OS account is required.

She names the drug class in Claude and asks for a comparison on those dimensions. The categorized stop reasons speak to her question about studies that ended early, while the interaction data covers use alongside other drugs.